The README for a birdsong-cataloging project needs a line telling contributors how to get Anthropic's command-line tool, `ant`, which they use with Claude Managed Agents (beta). Most contributors are on Macs, a few run Linux, and the maintainer doesn't want three sets of instructions.

One command covers macOS, Linux and Windows Subsystem for Linux (WSL):

```bash
curl -fsSL https://platform.claude.com/install/ant.sh | sh
```

That makes the curl installer the natural default for a mixed group. Mac users who manage software with Homebrew have a second choice:

```bash
brew install anthropics/tap/ant
```

The Homebrew method is listed for macOS, so the maintainer labels it that way in the README and points Linux and WSL contributors to the curl command. Either method gives a Mac contributor the `ant` CLI.